**Strict tool limit on Claude Sonnet 5.6**

Schema complexity limits are higher on Claude Sonnet 5.6 than on Claude Sonnet 5.5. For strict tool use in the Claude API, a single request to Claude Sonnet 5.6 can have 256 strict tools. The corresponding number for Claude Sonnet 5.5 is 20. An application that kept its strict tool count at or below 20 to fit Claude Sonnet 5.5 has room for many more on the newer model.